**Regular tool-calling baseline: token cost of the final response**

The regular tool-calling baseline in the Claude Cookbook guide on Programmatic Tool Calling (published November 24, 2025) was a Python agent on the Claude API that ran `claude-sonnet-4-6` against a mock team expense API. In regular tool calling, tool results pass through the model. The agent's final response alone used 52,533 input tokens and 992 output tokens, 53,525 in total. The input was that large because the raw expense records returned by the tools, with metadata such as receipt URLs and approval chains, had entered the model's context window.